# A conversation about the Compliance API between two claude.ai administrators

**Noor:** I found a retention setting in claude.ai, on the Data and privacy page under Organization settings. Does it control everything that we can reach through Anthropic's Compliance API?

**Tomas:** Only part of it. Data accessible through that API has a retention model of its own, outside the Legacy ZDR (legacy zero data retention) and HIPAA arrangements, and each kind of data has its own rule. Your setting is the organization's retention policy for chats, files, and project content from claude.ai.

**Noor:** So a chat lasts for the whole period that we choose?

**Tomas:** Unless a user deletes it earlier.

**Noor:** What about transcripts of someone's work in Claude Code on a laptop?

**Tomas:** Those are local session transcripts, which come from sessions on users' own machines in apps such as Cowork and Claude Code. Their default is 6 years. Set a finite custom conversation retention period on that same page, and they are stored for your period instead.

**Noor:** Is every local session captured?

**Tomas:** No. If ZDR is in effect for a local session, the Compliance API does not capture it. Organizations with HIPAA readiness enabled also follow a different rule, with 30-day storage of those transcripts.

**Noor:** I see 6 years listed for the Activity Feed too.

**Tomas:** Right, the feed holds its data for 6 years.

**Noor:** That leaves Cowork in the cloud.

**Tomas:** Its transcripts count as remote session transcripts, together with those from Claude Tag. That category has no default retention period, so do not assume that the 6-year figure carries over to it.